A slow subagent doesn't have to hold up a Claude Code conversation. The subagent, a separate Claude instance working on a delegated task, can be moved to the background, which lets the user keep talking with Claude until the results appear automatically on completion. The keyboard shortcut for this is Ctrl+B, and the command for viewing whatever is running in the background is `/tasks`.